**Support reply, late November 2024: "Which Claude model for a desktop-automation prototype?"**

*A fictional exchange, accurate to its date.*

**Question.** We want Claude to operate a desktop application. Can we use Claude Haiku 3.5? We also have a few tools of our own, and we would like to try them before writing code.

**Reply.** Start with the model. Two models reached the Claude API this autumn. An upgraded Claude Sonnet 3.5 arrived on October 22, 2024, and Claude Haiku 3.5 arrived on November 4, 2024, as a text-only model. The computer use tools, which Anthropic defines itself, were added on October 22, 2024, for use with the new Claude Sonnet 3.5. That is the model to prototype on.

For your own tools, open the Console Workbench. It gained support for tool use on November 20, 2024, so you can experiment there.

You mentioned that some of your tools must run strictly one after another. On October 3, 2024, the API added a way to turn off parallel tool use, in which Claude calls several tools at once. Set `disable_parallel_tool_use: true` in the `tool_choice` field and Claude uses at most one tool. "At most" includes zero, so your code should also handle a response with no tool call.

*Later note:* Claude Haiku 3.5 received vision support, the ability to analyze images, on February 24, 2025.